**Our nightly job logs a warning and moves on when a transparency log checkpoint's signature doesn't check out. Reasonable?**

A warning understates it. For Anthropic's Access Transparency log, in beta on the Compliance API, a checkpoint is the signed statement that commits to every entry so far, and one that fails the signature check should be handled as a verification failure. Have the job fail that run instead of continuing as though the checkpoint were good.

Then report the failure, either to your Anthropic account representative or to Anthropic support at https://support.claude.com. One known cause differs from this: an `axt-verify` release that does not carry the key in use exits with status `1`, and that clears after you run the matching release.